`offline_access` is the scope that gets your product a refresh token for a person who signs in with Claude, a beta service. Leave it out of `scope` in the sign-in request that your connector's authorization server sends to `auth.claude.com` during connector sign-up. A new sign-in that includes it can end the refresh token your product already holds for that person. The place to request `offline_access` is the sign-in that starts from your product itself.